### Reviewing a pull request: what is this `betas` string for?

*A junior dev added `fallbacks` to our Python call along with a dated string in `betas`. Is that string decoration, or does it do something?*

It switches the feature on. Server-side fallback, in which the Claude API reruns a refused request on a different model, is in beta, and beta headers are how you reach experimental features and new model capabilities before they join the standard API. Two values enable it: `server-side-fallback-2026-07-01` and `server-side-fallback-2026-06-01`. Send one with each request. In the Python SDK it looks like this:

```python
client = anthropic.Anthropic()

response = client.beta.messages.create(
    model="claude-opus-5-6",
    max_tokens=1024,
    fallbacks="default",
    messages=[{"role": "user", "content": "How do I prevent buffer overflows in C?"}],
    betas=["server-side-fallback-2026-07-01"],
)
print(response.model)
```

Approve the PR with the string left in.